Long-horizon agentic work, demanding reasoning, or evals that the newest Claude Opus model cannot satisfy even at higher effort are the cases that call for a step up on Claude Platform. The step starts with reading the candidate's data retention requirements, since some Claude models carry them and they should be checked before a first try. The model meant for these cases, Claude Fable 5.2, is one that has such requirements.